**Troubleshooting: Claude Desktop rejects a session file when resuming on an SSH host**

*Symptom.* In a Claude Desktop SSH remote session, a user picks a saved session with `/resume` and it doesn't come back. When the failure happens at the first message, it can show on a card titled `Couldn't start Claude Code on <host>`. A card titled `Something went wrong` doesn't give the reason, so have the user try again to see it.

*Where to look.* The session's file is on the host, under `~/.claude/projects`. Three messages point to it.

1. `That session's file is missing or didn't pass a safety check.` Confirm that the file exists under `~/.claude/projects`, then inspect its owner and mode.
2. `The host says that another user owns or can change that session's file`. This one concerns ownership and permissions. Running `sudo claude` can have written the file as root, or the file's mode can be `0664`.
3. `This session's file or folder on the host is missing or didn't pass a safety check.` Start with the folder that the session ran in, which must exist and which the SSH user must be able to enter. After that, check the file's presence, owner and mode as above.

*A second check.* Claude Desktop examines the session's files again at the first message and refuses a file that records a deferred tool call. The card's details then read:

```text
Claude Code wasn't started, because this session's file on the host couldn't be checked, can be changed by another user, or holds a command that would run by itself.
```

A file with the right owner and mode can therefore still be refused at the first message.